**Answering several tool calls from one response**

One Claude API response can request several tools, as happens with programmatic tool calling (PTC), the beta feature (`advanced-tool-use-2025-11-20`) in which code written by Claude calls tools from the code execution environment. The November 24, 2025 Claude Cookbook loop, written in Python, answers them all in one user message, not one message per call. Order matters in that loop. The assistant turn, `response.content`, goes into `messages` first. The `tool_result` blocks follow together, collected in a list named `tool_results`.

```python
# first: the assistant's response
messages.append({"role": "assistant", "content": response.content})
# then: every tool_result block, in one user message
messages.append({"role": "user", "content": tool_results})
```